Devon runs a three-person landscape design studio. He has been trying an AI assistant alone in the evenings, and now his two colleagues ask whether they could work with it together, or whether it is meant for one person only.

Claude, the AI assistant made by Anthropic, supports both ways of working. Anthropic's claude.com homepage says: "You can use Claude for your own personal use or create a Team account to collaborate with your teammates." Personal use covers what Devon has been doing by himself. A Team account is the option Anthropic names for collaborating with teammates.

So Devon has two routes. He can keep using Claude personally, or he can create a Team account so that he and his two colleagues can collaborate.